**Q: I read about context editing and compaction for Claude, but nothing like that shows up on my request in C#. Did the .NET SDK skip these features?**

They are in the Anthropic C# SDK, on the beta endpoint. The config types for context editing and for compaction come from `Anthropic.Models.Beta.Messages` and are used with `client.Beta.Messages.*`. Code that imports only `Anthropic.Models.Messages` won't see them.

For context editing, the beta `MessageCreateParams` takes settings like these:

```csharp
ContextManagement = new BetaContextManagementConfig
{
    Edits = [new BetaClearToolUses20250919Edit { Keep = new BetaToolUsesKeep(3) }]
},
Betas = ["context-management-2025-06-27"]
```

The `Keep` setting is optional. Match the beta value to the edit: `context-management-2025-06-27` goes with the context-editing example above, while `compact-2026-01-12` is for `BetaCompact20260112Edit`.